**Q: I keep seeing "action-creator" mentioned alongside Anthropic's email demo. What is it and where do I find it?**

It is a skill in the Email Agent Demo, part of Anthropic's `claude-agent-sdk-demos` repository on GitHub. The skill file is at `email-agent/agent/.claude/skills/action-creator/SKILL.md`. Its job is to create action templates, which are TypeScript files defining reusable operations tailored to one user. Each action executes email operations when the user clicks it in the chat interface, so a recurring task takes one click. Typical cases are sending a payment reminder to ACME Corp, forwarding bugs to engineering, or archiving old newsletters from specific sources.